To get every third- to fifth-grader writing before anyone talks, a discussion can follow the Think-Write-Pair-Share routine, starting with questions on general understanding, moving to key details, then to vocabulary and structure, and ending at the author's craft. After that, two Tier 2 vocabulary words are taught in the context of the text and reappear when students use them in the writing task. This is how the Discussion and Vocabulary phases work in the grades 3–5 ELA arc of the `k12-lesson-plan-creation` skill from Anthropic.